**The "Choosing the right model" guide**

"Choosing the right model" is a Claude Platform guide, located at platform.claude.com/docs/en/about-claude/models/choosing-a-model, for evaluating options across the Claude model family. It uses three criteria: capability, speed and cost. The family spans a range on these measures. Among the newest models that Anthropic measured for cost and intelligence, the order from lowest to highest cost and capability is Claude Haiku 5.5, Claude Sonnet 5.5, Claude Opus 5.5 and Claude Fable 5.2, the frontier model.